**Do I still need `[1m]` to get the million-token context in Claude Code?**

*I've always typed `opus[1m]` or `sonnet[1m]` for long sessions. A colleague says it does nothing now.*

Your colleague is right for newer models. In Claude Code, `sonnet[1m]` provides a 1 million token context window when the `sonnet` alias resolves to Sonnet 4.6, and `opus[1m]` gives Opus a 1 million token window for long sessions. Sonnet 5 and later and Opus 4.7 and later have a native 1M window, so the suffix has no effect once `sonnet` or `opus` resolves to one of those versions. On the Anthropic API, where the aliases give Opus 5.6 and Sonnet 5.6, you can leave it off.